**Who owns `trajectory/scores.tsv`**

`trajectory/scores.tsv` belongs to the report builder in the `/claude-api hillclimb` loop, which tunes a Claude-powered app against a fixed eval. Either builder, full or lite, regenerates it from what each run saved in its round directory `vN/`: `results.jsonl`, `summary.json` and the transcripts under `traces/`. The eval runner does not write this file.